Booking a flight with an aisle seat under $600, adding one night to a Chicago hotel stay, moving a Thursday flight to Friday, and getting a midsize rental car at O'Hare are the four tasks in a business travel plugin's example prompts for Claude. Each prompt is written in natural language and mentions Otto by name, with openings such as "Ask Otto to", "Have Otto" or simply "Otto,". The examples come from the Claude marketplace listing for Otto Travel.